# How to lay out a Zoom Team Chat bot like the official samples

The Zoom plugin's Team Chat samples reference, in Anthropic's knowledge-work-plugins repository, extracts conventions shared by Zoom's sample apps. These steps follow them.

**1. Add the top-level files.** The common layout has `server.js` for the Express app, `package.json` and `.env.example`.

**2. Create `routes/`.** Webhook handlers go in `webhook.js`. Add `oauth.js` for OAuth flows only if the app needs them.

**3. Create `utils/`.** It holds `zoom-api.js` for Zoom API wrappers, `auth.js` for token management and `validation.js` for input validation.

**4. Add optional folders.** `models/` contains database models and `views/` contains frontend templates, each only where applicable.

**5. Define the environment.** The reference says all samples use `.env` files with a similar structure: Zoom authentication values, third-party API keys if applicable, and server settings.

```bash
# Authentication
ZOOM_CLIENT_ID=
ZOOM_CLIENT_SECRET=
ZOOM_BOT_JID=
ZOOM_VERIFICATION_TOKEN=
ZOOM_ACCOUNT_ID=

# Third-party APIs (if applicable)
ANTHROPIC_API_KEY=
UNSPLASH_ACCESS_KEY=

# Server
PORT=4000
NODE_ENV=development
```

**6. Review any outside API and database code.** If the bot calls a third-party service and stores data, compare it with the unsplash-chatbot sample, an image search bot that does both. The reference lists four best practices for that sample: it handles API rate limiting, handles errors from external APIs, pools database connections and attends to user data privacy.